The path arguments of `ant apply` decide which Claude Managed Agents resources the `ant` CLI creates, so they should be individual definition files:

```sh
ant apply agents/<name>.md environments/<name>.yaml
```

Neither `.` nor any other directory belongs in that position. `ant apply` walks a directory and also creates whatever else in the repository looks like a resource. A Claude Code plugin's `agents/*.md` and `skills/*/SKILL.md` files are examples, and they may be files that the user never read.